**The disabled notice in Claude Tag**

The disabled notice is the message Claude Tag posts, in place of a reply, when someone mentions `@Claude` in a Slack channel where Claude is turned off. It applies when an admin has limited Claude to chosen channels and someone later invites the app into a different one. Claude stays silent there, and a mention only produces the notice that Claude is disabled in the channel. In a Slack Connect channel, one shared with another company, Claude posts no notice.